An estimated 1,870 hours of manual security work, equal to 234 person-days, is Anthropic's figure for what one internal tool handled over 30 days of usage. In that period the tool automated about 12,000 queries and about 27,000 tool calls, running on Claude Sonnet and Opus models. The tool is CLUE, short for Claude Looks Up Evidence, a detection and response platform from Anthropic's Detection Platform Engineering team. The numbers appear in the article "How Anthropic's cybersecurity team built a threat detection platform with Claude Code".